**Can the Claude tool runner handle a tool that reports "still running"?**

*One of my tools kicks off a slow job. I'd like to reply to Claude immediately and say the job is in progress. Will the SDK's tool runner manage that pattern?*

No. What you're describing is an async tool: a slow tool call that is answered right away with `status: "running"`. The tool runner, the beta helper in the Claude SDKs that automates the call-execute-return loop, doesn't support async tools. An agent that uses them needs a hand-written loop, in which your own code calls the API and sends the tool results. This is one of the exceptions to the usual advice of defaulting to the tool runner for custom-tool agents on the Messages API.